Signing in to a self-hosted Claude apps gateway from behind a corporate HTTP proxy that applies to the gateway requires one of two things. Either the proxy's hostname resolves to private addresses, or `NO_PROXY` contains the gateway host. The proxy is involved because Claude Code passes its requests, gateway-bound ones among them, through whatever proxy is set in `HTTPS_PROXY`.